**Q: When Claude makes a new PowerPoint deck with the pptx skill, does it just drop text boxes onto blank slides?**

Not by default. The pptx skill in Anthropic's anthropics/skills repository has Claude create new decks by writing a script for the `pptxgenjs` library, and it tells Claude to build each one as a "structured deck". That term means a presentation built on a theme, layouts, placeholders and sections. The skill gives two reasons: a structured deck can be restyled in one place, and someone can edit it in PowerPoint without fighting it. There is one exception. If the user asks for a quick throwaway, Claude may skip the structure. Every other new deck is supposed to be built the structured way.